**Giving Claude Code the IDs for Workload Identity Federation**

Workload Identity Federation in Claude Code takes a pair of identifiers from the environment: an organization ID and a federation rule ID. The organization ID goes in `ANTHROPIC_ORGANIZATION_ID`, and the rule's ID goes in `ANTHROPIC_FEDERATION_RULE_ID`. Set each one together with the other instead of supplying only half of the pair. Under the `env` key of a `settings.json` file, with placeholders standing in for the real IDs, they appear side by side:

```json
{
  "env": {
    "ANTHROPIC_ORGANIZATION_ID": "your-organization-id",
    "ANTHROPIC_FEDERATION_RULE_ID": "your-federation-rule-id"
  }
}
```